**A fetched page and a screenshot vanish from an agent's context**

A debugging agent fetches a URL and receives a screenshot of a stack trace. Twenty turns later, the application swaps those messages for a summary, and neither the fetched page nor the screenshot is in the request any longer. This loss is a stated limit of on-demand compaction, a beta Claude API feature: images, documents, `container_upload` blocks and fetched URLs inside the summarized messages disappear when the `compaction` block takes their place. The fix is to restate or re-upload whatever the remaining work depends on.